**Pairing session: confirming what a Claude Managed Agent's web tools are set to (Python SDK)**

Two developers are looking at this script for Claude Managed Agents (beta header `managed-agents-2026-04-01`):

```python
import json

client = Anthropic()

agent = client.beta.agents.create(
    name="Research Agent",
    model="claude-opus-5-6",
    tools=[{
        "type": "agent_toolset_20260401",
        "configs": [
            {"name": "web_search",
             "allowed_domains": ["docs.example.com", "arxiv.org"],
             "user_location": {"type": "approximate", "country": "US",
                               "timezone": "America/Los_Angeles"}},
            {"name": "web_fetch",
             "blocked_domains": ["ads.example.com"],
             "max_content_tokens": 50_000},
        ],
    }],
)

for tool in agent.tools:
    if tool.type == "agent_toolset_20260401":
        print(json.dumps([config.to_dict() for config in tool.configs], indent=2))
```

**Mara:** I expected the domains to be in a request. That's where I put them with the Messages API, right on the `web_search` or `web_fetch` tool.

**Ivo:** The fields are the same ones, `allowed_domains` and `blocked_domains`. Managed Agents takes them on the agent toolset instead, with a ceiling of 64 domains per list.

**Mara:** So this agent searches only `docs.example.com` and `arxiv.org`, localized by that `user_location`. What about fetching?

**Ivo:** Its entry blocks `ads.example.com`, and `max_content_tokens` caps the fetched content that goes into the context at `50_000`. The loop at the bottom prints the toolset's configs from the created agent, so we can check them.

**Mara:** Our analyst wants to change the site lists and doesn't use Python.

**Ivo:** She can use the Claude Console. The agent form has a **Built-in tools** card, and its `web_search` and `web_fetch` rows set allowed or blocked domains.

**Mara:** And if she wants a different time zone or a smaller cap?

**Ivo:** For `user_location` and `max_content_tokens`, she edits the **Raw** view of the agent's configuration.